Knowing which meetings deserve prep time, and having everything in one readable place, both come from how a week-ahead request to Claude Cowork is worded. To get a real priority judgment and not a flat treatment of all meetings, the user asks Claude to "flag the three I most need to prep for". For one combined read on Sunday in place of many separate files, the instruction is to write everything to a single week-ahead doc.